# Which switch turns Claude Tag back on in a Slack channel?

Claude Tag has several on/off switches for Slack channels, and the right one depends on the message shown and on how the **Slack** page is laid out. All of them are at `claude.ai/admin-settings/claude-tag`, on the **Channels** tab under **Claude's access**, where an Owner or a Claude Tag admin turns a channel back on.

**If the notice starts "Claude is off in channels shared across your Slack workspaces":** the channel is shared across workspaces in a Slack Enterprise Grid, and **Respond in all channels** is off. Select the **Slack** row and turn that switch on. The channel's own switch is the wrong choice here, because turning it on won't clear this notice.

**If the reply is "Claude is disabled in this channel" and the Slack page shows one Respond in channels switch instead of per-channel switches:** either that switch is off, or the channel's workspace has been switched off on its own. Select the **Slack** row and check that **Respond in channels** is on.

**If the reply is "Claude is disabled in this channel" and you want to restore only that channel:** select the channel, go to its **General** tab, and turn on **Enable Claude Tag in this channel**.

**If the channel inherits its off state from the Slack page and you want a wider fix:** select the **Slack** row and turn on **Respond in all channels**, found at the top of the **General** tab. Every other channel that inherits the switch from the **Slack** page gets Claude back too, so choose this only when that is the result you want.

Finish by mentioning Claude in the channel and confirming that it replies.